Rental cars were unlocking for the wrong customers in a test run of a fleet app written in Java. Its handler executed the custom tool `unlock_vehicle` the moment Claude Managed Agents (beta) emitted an `agent.custom_tool_use` event, even though the tool had a permission policy attached.

A custom tool is one that the application runs itself, so the server's verdict only takes effect if the application reads it. Each call carries that verdict in `evaluated_permission`, spelled `evaluatedPermission` in Java and PHP and `EvaluatedPermission` in C# and Go. The handler has to check it on every call before running anything. The value is one of three: `allow` means run the tool and send the result, `ask` means approve or deny first and run only if approved, and `deny` means skip the call. Without this check, an application can run denied calls or calls still waiting for approval.